Can a sandboxed command write outside its writable area through a symbolic link? When the link lies within an allowed write path and points outside it, the answer is no: the write gets refused. The reverse case is harmless, since a link pointing into an allowed write path is simply another name for that location. What counts is the final destination, not the link's position, under the Linux and macOS write rules of Anthropic Sandbox Runtime (srt).